To cap spending, Mateo put a dollar limit on the nightly tests of his Claude Code plugin. On expensive nights, a few runs show scores that don't line up with earlier nights.

The limit is the `--max-cost-usd` ceiling of `claude plugin eval` (Claude Code v2.1.269 or later), which applies to the run's list-price cost estimate. The ceiling can skip a run's judge graders, the checks in which a second model judges the reply. In the JSON result, `cases[].arms.with[].skippedPaidGraders` is `true` for such a run, and its score isn't comparable.

Mateo leaves those runs out of any trend he charts:

```python
import json

result = json.load(open("results.json"))
for case in result["cases"]:
    usable = [r for r in case["arms"]["with"]
              if not r.get("skippedPaidGraders")]
    print(case["name"], len(usable))
```

Documents with `partial: true` stay out of the trend as well.